**A colleague insists Agent Skills only run with `code_execution_20260521`. True?**

That's mistaken. Agent Skills in the Claude Messages API need the code execution tool, and any current version of that tool satisfies the requirement. `code_execution_20260521` is the version that appears in Anthropic's Skills examples, but Skills also work with others, `code_execution_20250825` among them. In Python, either entry is a valid way to enable the tool:

```python
tools=[{"type": "code_execution_20260521", "name": "code_execution"}]
tools=[{"type": "code_execution_20250825", "name": "code_execution"}]
```

If you choose a different version, copy its tool `type` string as listed in the code execution tool documentation. Your `model` still has to be one that supports the code execution tool.